`refusing to apply` is a message that `ant apply` can print while provisioning the copilot-kit-ag-ui finance assistant quickstart in anthropics/claude-quickstarts. It means that a resource was changed or archived in the Console. The quickstart's `CLAUDE.md`, which guides Claude Code through setup, says to show the user the reason first, before reaching for the `--force` flag.